An empty result still says something: a platform with no brand content is useful information, so the gap is recorded in the discovery report. Two other steps apply after a zero-result search, namely retrying with broader terms ("marketing", "sales") and confirming that the platform is really connected and authenticated. This handling of no results is what the discover-brand skill prescribes for Claude in Brand Voice, the Tribe AI plugin for Claude Cowork.